Choosing a model for an agent that will work with mounted files starts with checking its ID. Among 5-series IDs, the options are `claude-fable-5-2`, `claude-mythos-5-2`, `claude-fable-5-1`, `claude-mythos-5-1`, `claude-fable-5`, `claude-mythos-5`, `claude-opus-5-6`, `claude-opus-5-5`, `claude-opus-5`, `claude-sonnet-5-6`, `claude-sonnet-5-5`, `claude-sonnet-5` and `claude-haiku-5-5`. Among 4-series IDs, they are `claude-opus-4-8`, `claude-opus-4-7`, `claude-opus-4-6`, `claude-sonnet-4-6`, `claude-opus-4-5-20251101` and `claude-haiku-4-5-20251001`. `claude-mythos-preview` is supported as well. Together these are the models for file mounting in Claude Managed Agents, which is in beta.